Staying on a version 4 Claude model doesn't rule out showing users a streamed summary of Claude's reasoning. A project that calls `claude-sonnet-4-6` qualifies, and so does one on `claude-haiku-4-5-20251001`. Among Opus models, `claude-opus-4-5-20251101`, `claude-opus-4-6`, `claude-opus-4-7` and `claude-opus-4-8` are covered. These six are the version 4 entries on the supported-model list for streaming thinking summaries on the Claude API.